To cut spending well below the cost of standard Claude API calls, a developer can look for work that reuses the same context and has no deadline pressure, such as many questions about one long document. Such work suits two features at once. Sending it through the Batch API while also using prompt caching costs significantly less than standard calls, because the two discounts can be combined.